A classifier that sends one Claude API request per item, a product whose key wait is the first call of each task, and an application that reconstructs its history each turn all have something in common: none of them gets faster from a feature that only trims what follow-up calls upload to a growing history. That feature is the message thread. Even where it does apply, a short prompt usually leaves its effect too small to distinguish.